# What a self-hosted Claude Managed Agents server does by default

A self-hosted Claude Managed Agents server reads its settings from one YAML file and its credentials from its environment. Access to the self-hosted product is requested through an Anthropic account team. Any setting that is absent from both the file and the environment takes its default, and those defaults decide how a minimally configured server behaves.

The server accepts connections at `127.0.0.1:8400`. That value belongs to `server.addr`, whose environment variable is `CMA_SERVER__ADDR`.

Data is kept according to `store.backend`. Its default, `memory`, loses everything when the server restarts. The alternative, `postgres`, needs a PostgreSQL connection string in `store.database_url`.

The backend also affects the server API key, `server.api_key`, which has no default value. On `memory`, a server that was given no key generates one, writes it to a file, and prints that file's path in its log. On `postgres`, the key must be supplied unless `auth.refuse_server_api_key` is `true`.

IDs that the server creates carry a marker after their prefix. Since `server.id_marker` starts out as `local`, they look like `sesn_local_01…`. The value `none` produces the hosted service's form, `sesn_01…`.

Logs are written as `text` at level `info`, and they omit the error messages of `4xx` and `5xx` responses because `logging.errors` is `false`. `logging.format` also accepts `json`, and `logging.level` also accepts `debug`, `warn`, and `error`.

Written out as a settings file, where each dot in a key becomes a level of nesting, these defaults are:

```yaml
server:
  addr: 127.0.0.1:8400
  id_marker: local
logging:
  format: text
  level: info
  errors: false
store:
  backend: memory
```